Priya, a data scientist at a publishing house, has two ranked lists of manuscript excerpts for each query, one from embedding search and one from BM25 keyword search. She knows only the position of each excerpt in each list and needs a formula that turns those positions into one number.

Reciprocal Rank Fusion (RRF), taught in Claude Academy's "Claude with Amazon Bedrock" course for hybrid RAG search, supplies it:

```
RRF_score(d) = Σ(1 / (k + rank_i(d)))
```

Here `d` is a document, `rank_i(d)` is the rank of document `d` in the i-th ranking system, and `k` is a constant, typically 60. For each excerpt, Priya adds `k` to its rank in the vector list and takes the reciprocal, does the same for the BM25 list, and sums the results. An excerpt ranked first in one list and second in the other scores 1/(k+1) + 1/(k+2).